A news-digest app throttles its Claude calls with one counter per model version, on the assumption that every version has a private allowance. The developer wants to check that assumption against real configuration.

The Rate Limits API, part of the Claude Admin API, shows the actual structure. Each entry in its response stands for one rate limit group. Model limits are grouped, so several model versions share a single set of limits. For example, a response can list `claude-opus-5-5` and `claude-opus-5-6` in the same entry, in which case Claude Opus 5.5 and Claude Opus 5.6 count against the same limits. The app should keep one counter per group.

The remaining groups cover the Message Batches API and the web search tool. To narrow the list to a single kind of group, the developer adds the `group_type` query parameter to the request.